**Reaching the chat without the icon**

Half an hour before a demo, a DevOps engineer named Sam wants Claude's help with a deployment script in VS Code. The Claude icon he normally clicks isn't visible, and he has no time to find out why.

The icon is only one way in. The Claude Code VS Code extension's chat panel can also be opened from the Status Bar or from the Command Palette. Sam reaches the Command Palette with `Ctrl+Shift+P` on Windows or Linux, or `Cmd+Shift+P` on Mac.

One limit applies: the extension doesn't work in VS Code's Restricted Mode. Later, Sam can track down the missing icon by opening a file, checking workspace trust, confirming VS Code is 1.94.0 or later, and temporarily turning off other AI extensions.